You may want Claude Code in the terminal to run without the skills you've turned on in the Claude app. On v2.1.273 or later, signing in with the same Claude account loads them (API key sign-in and cloud providers such as Amazon Bedrock don't sync skills at all). The off switch is in Claude Code's own settings, where you give the value `false` to `syncClaudeAiSkills`.